Four detectors in the anthropics/healthcare fraud-detection skill are routed by the state a member is enrolled in. D3 relies on that state for its state-excluded-provider checks, and D4, D19 and D20 rely on it for state policy lookup. The value originates in the payer's 834 feed or member master and is loaded into the `enrollment` table, the skill's coverage timeline, under the column name `enrolled_state`.